**Seeing a Claude apps gateway spend limit from Claude Code**

Developers behind a Claude apps gateway with spend limits received two places to see that limit in Claude Code 2.1.251 (August 28, 2026). For a check inside a session, the `/usage` command gained a Spend limit bar:

```
/usage
```

For a status line that should carry the same kind of information, the release introduced a field named `rate_limits.spend_limit`.